**`CLAUDE_CODE_DISABLE_MCP_TASKS`**

`CLAUDE_CODE_DISABLE_MCP_TASKS`, set to `1`, turns off MCP tasks in Claude Code. MCP tasks are long-running tool calls. Claude Code 2.1.347, released December 14, 2026, brought them to more places: forks, subagents in VS Code and Claude Desktop, and both of those apps when they run on Bedrock, Vertex or Foundry.

```
CLAUDE_CODE_DISABLE_MCP_TASKS=1
```